At the end of each term, a music school's async Python job asks Claude to polish hundreds of progress notes at the same time. The code already awaits its calls, and the developer wants better concurrency without rewriting them.

The Anthropic Python SDK lets the async client change its HTTP backend. The default is `httpx2`; `aiohttp` is the alternative for improved async performance. First run `pip install "anthropic[aiohttp]"`, then import `DefaultAioHttpClient` from `anthropic` and pass an instance as `http_client`:

```python
import asyncio
from anthropic import AsyncAnthropic, DefaultAioHttpClient


async def main() -> None:
    async with AsyncAnthropic(http_client=DefaultAioHttpClient()) as client:
        message = await client.messages.create(
            max_tokens=1024,
            messages=[{"role": "user", "content": "Polish this note: good scales."}],
            model="claude-opus-5-6",
        )
        print(message.content)


asyncio.run(main())
```

Only the client construction differs, and the `messages.create` calls stay as they were.